**Detecting a protected call in a JSON-RPC body**

Before a lazy-authentication MCP server can refuse Claude with a `401`, it must know whether the request targets a protected tool. The example TypeScript server handles both a single JSON-RPC message and an array by normalizing first:

```ts
const messages = Array.isArray(body) ? body : [body];
```

Each message is then tested for `method === "tools/call"` and for a string `params.name` found in `PROTECTED_TOOLS`, the set of tool names that need the user's account. One match anywhere in the body is enough for a true result. The function doing this is `callsProtectedTool(body)`.